Six skills divide up the work of checking a website's visibility in AI search. A page audit is handled by `aeo-audit`, citation tracking by `ai-citation-tracker`, and the robots.txt check by `ai-crawler-check`. Tracking is configured through `ai-visibility-setup`, while the recurring reports come from `daily-ai-visibility-report` and `weekly-ai-visibility-report`. All six ship in "AEO Skills: AI Visibility Audit and Reports", the Claude marketplace plugin made by Atlan.